High severity in Claude Security marks a finding with serious impact that still falls short of Critical, the top level. It falls short because the attacker needs a login or a victim's action, or because the damage is partial, for example when data can be read but not changed. SQL injection behind a login that lets an attacker read and change data is a typical example. Claude Security is in beta for users on Enterprise plans.